**Q: Before I start on a C++ Zoom integration for Windows, what working sample code does the Zoom plugin's skill actually give me?**

The `zoom-meeting-sdk-windows` skill, from the partner-built Zoom plugin in Anthropic's knowledge-work-plugins repository, lists nine examples described as complete working code. They cover JWT authentication, raw video capture with YUV420 (including recording vs streaming), and SDK-rendered video containers for a custom UI. Others show how to create, manage and join breakout rooms, send and receive chat messages with rich formatting, and use live transcription and closed captions. The remaining three handle local MP4 recording with a permission flow, screen share raw data capture, and sending raw data as a virtual camera, microphone or share.